**What separates the organization pin startup errors?**

*Our TypeScript Agent SDK tool runs on managed laptops, and the logs show `org_pin_api_key_conflict`, `org_verify_failed` and `org_pin_mismatch`. They look alike to me.*

All three are values of `startup_failure_reason`, the result field (Agent SDK v0.3.274 or later) that says why Claude Code refused to start. The pin determines which organization a sign-in may belong to.

- `org_pin_api_key_conflict`: Managed settings require a first-party or Cloud gateway sign-in, but an API key, auth token, or `apiKeyHelper` is configured instead.
- `org_verify_failed`: The sign-in's organization couldn't be verified against the pin, for example because of a network failure or a revoked token.
- `org_pin_mismatch`: The sign-in belongs to an organization the pin doesn't allow.

The first concerns the kind of credential, the second a check that couldn't succeed, and the third the wrong organization.